Priya's colleague sent her a link to a lunch-order sheet that he built in Claude. When she went to use it, a message appeared saying that what she entered would be visible to other people, and she wondered whether something had gone wrong.

Nothing is broken. The sheet is a Claude artifact, a small tool Claude made, and it uses shared storage, which means everyone sees and works with the same data. The first time a person uses an artifact with shared storage, Claude shows a confirmation explaining that their data will be visible to others using it.

For Priya, the message means that her order will be seen by the other people using the sheet, so she should consider that before typing anything sensitive. Artifact storage is available on Pro, Max, Ultra, Team, and Enterprise plans, on Claude on the web and Claude Desktop.